**Enterprise Frontier Safeguards on Bedrock and a BAA with Anthropic**

*New to this, sorry. Can a company that signed a BAA with Anthropic get EFS on Amazon Bedrock?*

Not at present. When a company has a Business Associate Agreement (BAA) with Anthropic, Enterprise Frontier Safeguards (EFS) is currently unavailable to that organization on Amazon Bedrock, where EFS is in beta. The limit is tied to the organization and its agreement with Anthropic.

Keep it distinct from the rule about traffic content. That second rule says EFS must not be used for traffic that includes protected health information (PHI), and it holds even when you have a BAA with your cloud provider.